An admin changes a security setting and wants code to check where the organization stands afterward. On Claude Platform, a fresh call to the Compliance API gives an up-to-date reading, because the controls are evaluated at request time. The reply lists entries, one per control, each with its own result. That list should not be presented as the full inventory, since it spans most of the organization's security controls rather than every one. The call that does this is the Security posture endpoint, `GET /v1/compliance/organizations/{organization_id}/security_posture`.